Claude Enterprise connects to internal document search, vendor data and the research management system, according to Anthropic's guide "The AI investment firm." The guide says that because of these connections, investment teams get answers that cite multiple sources. It makes the point under the front-office use case called "Researching the team's archives."